Analyzing a company's earnings, generating investment ideas and drafting initiating coverage reports are three equity research tasks that a Claude plugin is built to handle. According to its entry in the Claude plugin marketplace, it carries them out using structured equity research workflows. The plugin that does this work is called Equity Research.